A repository URL in self-hosted Claude Managed Agents consists of a host followed by exactly one owner and one repository name. That shape rules out any repository kept in a GitLab subgroup, where the path holds more than those two parts. The limit comes from the URL format, so it applies even when the GitLab host is listed in `git.allowed_hostnames`, the setting that names the permitted Git hosts.